**Q: Can I block just the Slack connector from claude.ai in Claude Code? Its name has a space and a dot in it, so I figured the name field would reject it.**

The denylist accepts that name. In `deniedMcpServers`, `serverName` takes any non-empty string without leading or trailing whitespace, so you can block a claude.ai connector by its display name:

```json
{
  "deniedMcpServers": [
    { "serverName": "claude.ai Slack" }
  ]
}
```

This blocks the Slack connector listed under that exact name, with no wildcard matching. A connector's display name can change, and the entry matches only the name you wrote, so it isn't a security control. The stricter character rule you had in mind (letters, numbers, hyphens, and underscores) applies to `serverName` in `allowedMcpServers`.